`meeting.sharing_started` and `meeting.sharing_ended` are Zoom WebSocket events triggered when screen sharing begins and ends, respectively. Both sample payloads in the partner-built Zoom plugin's event reference include a `participant` object with `id` and `user_name`. Only the `meeting.sharing_started` sample adds `sharing_details`, which has `content` and `date_time`.

```json
{
  "event": "meeting.sharing_started",
  "payload": {
    "account_id": "abcD3ojkdbjfg",
    "object": {
      "id": 1234567890,
      "uuid": "abcdefgh-1234-5678-abcd-1234567890ab",
      "participant": {
        "id": "participant123",
        "user_name": "John Doe"
      },
      "sharing_details": {
        "content": "screen",
        "date_time": "2024-01-25T10:15:00Z"
      }
    }
  }
}
```